List Federation Rule Workspaces (`GET /v1/organizations/federation_rules/{federation_rule_id}/workspaces`) is a beta Claude API endpoint that does not paginate. A single response contains all the workspace enablements for the requested federation rule. The endpoint accepts the `limit` and `page` query parameters, but neither changes the result, and the response field `next_page` is always `null`.